A chief operating officer at an asset manager has budget to pilot an AI tool and must decide which work to try it on first. Her partners each nominate their own favorite task, and she needs a principle for choosing. Anthropic's guide "The AI Investment Firm" offers one on its page "Key implementations by strategy": where a firm should start with Claude depends on where the firm's people spend their hours. The same page adds that each kind of firm also has processes the others don't. In practice she would look at how her staff's time is actually divided, then read the entry for her type of firm to find both starting points and distinctive processes. The guide's team pages work differently, since they apply to every kind of firm, whatever its strategy.